Native context is section 5 of the dossier template in binder-gauntlet, Anthropic's skill for designing and checking de novo miniprotein binders. It lists the target's glycosylation sequons or annotated sites, disulfides and natural variants that lie within or adjacent to each binder footprint. It also gives the result of re-predicting the leads against the full extracellular region or full domain architecture, and the approach direction relative to the membrane or neighbouring domains.